Compliance Access Keys, recognizable by the prefix `sk-ant-api01-...`, receive their scopes once, when they are created. A scope is a permission such as `read:compliance_org_data` that a Claude Compliance API endpoint checks before it answers. Nothing can be added to an existing key afterward. When such a key gets a 403 `permission_error` for a missing scope, the fix is to create another key and select the scope during creation.